Before her company trials any finance software, Priya, an enterprise architect, fills in a review form. One field asks which AI sits underneath the product, and another asks what the vendor adds on top of it.

For BlackLine, the first field has two names: the platform is powered by Verity AI and Claude. The second field can be completed from BlackLine's Claude Marketplace listing, which says the platform combines advanced AI capabilities with deep financial process expertise and built-in controls. The listing gives the purpose of that combination as greater efficiency, accuracy and confidence across financial operations.

Priya therefore enters "Verity AI and Claude" as the AI. Under vendor additions she writes financial process expertise and built-in controls. She marks the efficiency, accuracy and confidence benefits as BlackLine's own statement on the Claude Marketplace.